**Limits reached sooner by people who send very long prompts**

Paolo tracks spending for a legislative research office. Staff who paste entire bills and lengthy reports into their prompts began reaching their caps sooner, although they send about as many requests as before. He wonders whether the usage pages are miscounting.

A change in Claude for Government release 2026.10.07.1 can account for it. Usage limits, spend caps and usage pages were changed to count requests with long prompts at a model's higher price for them, where a model has one.

The condition is important: the higher count applies only to models that have a higher price for long prompts. All three places were changed together, so the figures Paolo reads on usage pages reflect the same pricing that limits and caps apply. He can review the caps of staff who routinely send long prompts.